**40+ meetings booked monthly by an AI agent**

Booking 40+ meetings each month was the result that one SaaS startup got from an AI agent assigned to identify leads and personalize the first outreach. With that work delegated, its salespeople could turn to high-value conversations and strategic account development. The agent ran on Claude and was built with Lindy, and the example is reported in Anthropic's case study of that automation platform.